# `Input` and `Select`: two controls for Claude Code mods

A mod is a Claude Code plugin that runs code, and it draws its interface from elements. `Input` and `Select` are controls: the user moves between controls with Tab and operates the one that has the focus.

## Free text with `Input`

`Input` is a text field. By default it holds a single line, and pressing Enter runs its `onSubmit` callback:

```javascript
const noop = () => {} // stands in for your own callback

Input({
  key: 'title',
  label: 'Title',
  placeholder: 'Type a title and press Enter',
  value: '',
  submitLabel: 'save',
  onSubmit: noop,
})
```

The field looks different depending on the focus. Unfocused, it shows the label `Title` and the placeholder. Once focused, the label is drawn in bold, a cursor appears, and the `submitLabel` text, here `save`, follows a `⏎` sign. When the user types, the typed letters replace the placeholder.

## A fixed list with `Select`

When the answer is one of several known options, `Select` presents them and calls `onSelect` with the `value` of the option the user picked:

```javascript
let picked = 'md'

Select({
  key: 'format',
  label: 'Format',
  value: picked,
  options: [
    { value: 'md', label: 'Markdown' },
    { value: 'html', label: 'HTML' },
    { value: 'txt', label: 'Plain text' },
  ],
  onSelect: (value) => {
    picked = value
  },
})
```

Each option pairs a `value` for the code with a `label` for the screen, and the variable `picked` keeps the choice. While closed, this picker shows `Format` and the current option, `Markdown`. Opened, it lists all three options and marks one of them. Picking `HTML` closes the list, and `HTML` then appears as the current option.